A `code_execution_tool_result` block keeps its regular shape in this example of a timed-out programmatic tool call on the Claude API. Programmatic calls come from Claude's code (code execution version `code_execution_20260120` or later) and time out after about 4 minutes without a result. Here `return_code` is 0 and `stdout` is empty, and only `stderr` holds the `TimeoutError` naming the tool:

```json
{
  "type": "code_execution_tool_result",
  "tool_use_id": "srvtoolu_abc123",
  "content": {
    "type": "code_execution_result",
    "stdout": "",
    "stderr": "TimeoutError: Calling tool ['query_database'] timed out (no response after 270s).",
    "return_code": 0,
    "content": []
  }
}
```